**A collector that accepts only cumulative metrics**

Some collectors take cumulative metrics and nothing else, while Claude Code emits delta metrics unless told otherwise. Placing the Claude apps gateway in between does not resolve the mismatch, because the gateway forwards metrics in the form it received them. The change has to be made on the sessions that produce the data, in the `env` block that each kind of session reads. The setting is `OTEL_EXPORTER_OTLP_METRICS_TEMPORALITY_PREFERENCE` with the value `cumulative`.